Amara, a platform engineer, uses a path variable in the body of her Claude Code skill. In the frontmatter's tool rule she typed the full path by hand, assuming that variables only work in the body. The two paths now drift apart whenever someone installs the skill elsewhere.

Her assumption is too narrow. Claude Code substitutes `${CLAUDE_SKILL_DIR}` (the directory holding the skill's `SKILL.md`) and `${CLAUDE_PROJECT_DIR}` (usually the directory the session started in) in two places: the skill's markdown content, and Bash rules in the `allowed-tools` frontmatter.

```yaml
---
name: lint
description: Run the project's lint script
allowed-tools: Bash("${CLAUDE_PROJECT_DIR}/scripts/lint.sh" *)
---

Run `"${CLAUDE_PROJECT_DIR}/scripts/lint.sh" <path>`.
```

In a plugin skill, `${CLAUDE_PLUGIN_ROOT}` (the plugin's installation directory) and `${CLAUDE_PLUGIN_DATA}` (its persistent data directory) are substituted in those same two places. These two plugin variables apply only to plugin skills.